# `plugin.name` and `marketplace.name` on Claude Code's cost counter

The cost counter in Claude Code's OpenTelemetry export carries `plugin.name` and `marketplace.name` when the active skill or subagent belongs to a plugin, which lets an administrator see a plugin's API spend. Redaction changes this for plugins that are neither built in nor from official-tier marketplaces. For them, `plugin.name` is `third-party` or the real name by default, and becomes the real name with `OTEL_LOG_TOOL_DETAILS=1`. Their `marketplace.name` is absent from the cost counter in both cases.